**The Sign in again prompt**

**Sign in again** is the prompt that Claude Desktop on 3P shows when the Google refresh token it stored has been revoked or has expired. It applies to in-app Google sign-in for Google Cloud's Agent Platform (formerly Vertex AI), where the refresh token is the credential that the app exchanges for short-lived access tokens. Clicking the prompt reopens the Google consent flow in the browser.